**One of our memories was deleted. I figure its ID is dead now, so there's no way to look up what happened to it, right?**

The ID is still usable. List Memory Versions, the beta Claude API endpoint for a memory store's history, has a `memory_id` query parameter that narrows results to versions of a single memory (a `mem_...` ID), and the filter keeps working after that memory has been deleted:

```
GET /v1/memory_stores/{memory_store_id}/memory_versions?memory_id=mem_011CZkZ9X2dpNyB6YbtxvB6e
```

Among the results is the version whose `operation` is `deleted`, the record of the deletion itself. That holds only while the memory's versions are retained.